**Our CA replacement was half done when the Claude Enterprise MCP tunnel token leaked. Which fingerprints go on the list for the Owner?**

Include the old certificate authority (CA) fingerprint from your records, alongside the ones you print, if a proxy might still serve the old server certificate. A proxy can use an old CA that the fingerprint command doesn't print, so, with the Owner's help, you add the old fingerprint in two cases:

- A CA replacement failed or isn't finished, or a CA was lost, and a proxy, including one on an added host, might still serve the old server certificate.
- An install that has ever connected to this tunnel prints nothing, or prints a fingerprint that an Owner doesn't find under **Certificates**.